**Q: I usually have several STAAD.Pro models open in separate running copies of the program. My understanding is that Bentley's MCP server for Claude can handle more than one at a time. Correct?**

Correct. The OpenSTAAD MCP Server, made by Bentley Systems Inc. and listed in the Claude marketplace, has what Bentley calls "Multi-instance support." An instance here is a running copy of STAAD.Pro, and the server connects to multiple running instances simultaneously. The point of doing so is to parallelize tasks across models. The usual requirement still holds: STAAD.Pro has to be installed locally and running.